**SharedArrayBuffer and the Zoom Video SDK for Web**

SharedArrayBuffer is the feature that the Zoom plugin's video-sdk/web skill, in Anthropic's knowledge-work-plugins repository, links to HD video in the Zoom Video SDK for Web. For optimal performance and HD video, the skill says to configure the two response headers below on the server. It also notes that as of v1.11.2, SharedArrayBuffer is elective and not strictly required.

```
Cross-Origin-Opener-Policy: same-origin
Cross-Origin-Embedder-Policy: require-corp
```